**My manager wants to know whether the effort we put into governing local MCP servers counts toward regulation at all, or if it's purely a security cost.**

It often does double duty. Software supply chain regulation, with the EU Cyber Resilience Act as one example, increasingly expects SBOMs (software bills of materials, which list a program's components), update processes and vulnerability handling. Those are the same practices an organization adopts to manage local Model Context Protocol (MCP) servers across its machines: requiring an SBOM before a server joins the allowlist, pushing fixed and pinned versions through an approved channel, and planning how to respond when a server or its SDK proves vulnerable. Keep your own regulatory context in mind as you set these up.